**`otel/sdk` and `stdouttrace` for the Anthropic Go SDK**

`go.opentelemetry.io/otel/sdk` is the OpenTelemetry SDK for Go, and `go.opentelemetry.io/otel/exporters/stdout/stdouttrace` is its stdout trace exporter, which serves as the console exporter that prints spans. A Go application fetches the pair when it traces the Anthropic SDK and isn't using the OpenTelemetry SDK yet:

```bash
go get go.opentelemetry.io/otel/sdk go.opentelemetry.io/otel/exporters/stdout/stdouttrace
```